Anthropic Interviewer is a research survey tool on consumer products such as Claude Free, Pro, and Max, and its interviews may be shared or published outside Anthropic. For sessions completed on or after September 29, 2026, Anthropic de-links an interview from the participant's Claude account information first, before any external sharing or publication of that interview takes place.